**Enforce verdicts**, when switched off on the Inference hooks settings page in claude.ai (Claude Enterprise), ends all checks within about a minute, and nothing further is sent to the organization's AI security server. Requests already in flight finish under the earlier setting. Because the settings page remains accessible, this switch is the right way to pause enforcement during work on the server.